`Idle compaction` is a row in Claude Code's `/config` command, added in version 2.1.302. It turns idle compaction off, and it can turn the feature back on again. The same release also changed the notices that Claude Code shows after an idle compaction has taken place, so that they now say how to turn idle compaction off.